**Each of our departments has its own Claude Enterprise usage allowance by default, right? So if engineering goes wild, marketing isn't affected?**

Not by default. Claude Enterprise consumption comes from a single organization-wide pool, so a heavy month in engineering draws down the same pool marketing relies on. Consumption, and not only headcount, drives the bill. Whether one group can actually run the pool down depends on the spend caps you configure, which are ceilings on spend available at three levels. None of the three is mandatory, and a level you leave uncapped is simply unlimited. If you want protection from one group's heavy month, you have to set caps yourself.